SEP-1319 is a proposal (SEP) for the Model Context Protocol (MCP) titled "Decouple Request Payload from RPC Methods Definition". Its type is Standards Track and its status is Final. The author is @kurtisvg, who created it on 2025-08-08. It has no sponsor, and its pull request is #1319 in the `modelcontextprotocol/modelcontextprotocol` repository on GitHub. As a Final proposal, it records the design as accepted, while the current MCP specification holds the authoritative requirements.